When a Zoom user's access token has expired, an app gets a new one by presenting the refresh token it received during the code exchange. It sends this body:

```
grant_type=refresh_token&refresh_token={refreshToken}
```

The destination is `https://zoom.us/oauth/token`, reached by POST with the header `Content-Type: application/x-www-form-urlencoded` and Basic authorization made from base64 of `clientId:clientSecret`. The Authentication Guide in the Zoom plugin for Claude lists this call as Step 5, "Refresh Token", of User OAuth 2.0.